Turning Einstein Bots into Agentforce agents involves steps such as per-bot Agent Spec generation, planner reconciliation across the bots, and authoring through the `agentforce-generate` skill. The Agentforce ADLC plugin in the Claude marketplace has a skill that coordinates these steps so the upgrade runs from end to end in one pass. Its name is `agentforce-bot-upgrade`.